**What counts as submitting something under the Anthropic Terraform CLA, and can I share an idea without it counting?**

"Submitted" is broad in the Anthropic Terraform project's Individual Contributor License Agreement (CLA) v2.2. It means any electronic, verbal or written communication sent to Anthropic, PBC or its representatives. The listed examples, which are not exhaustive, are electronic mailing lists, source code control systems and issue tracking systems managed by or on behalf of Anthropic for discussing and improving the Work, meaning the products Anthropic owns or manages. There is a way to opt out: communication that you conspicuously mark, or otherwise designate in writing, as "Not a Contribution" is excluded.